# Reading a 400, 404 or 503 under Enterprise Frontier Safeguards

This lookup is ordered by HTTP status, for engineers at a platform that offers Enterprise Frontier Safeguards (EFS) to its customers on Claude Platform.

## 400 on a request in a workspace with EFS on

Open the error body and read `error.details.error_code`. An approval refusal from Anthropic carries `storage_not_approved`, `human_review_exemption_not_approved` or `access_transparency_not_approved`.

Note which workspace received the request before going further. Seeing `access_transparency_not_approved` doesn't show that EFS was on, because the platform's workspace without EFS can return that code as well. Requests refused there are handled through the procedure for customers without EFS.

## 404 on reading a message

Find out who holds the bucket. A platform that holds it should search it for the message's Transcript. When the bucket belongs to the customer, the review is the customer's.

Sending the read again is pointless in two situations:

- The credential is an access token, and the message is in the organization that carries the customers' traffic.
- The message comes from a workspace with a present or past link to a user profile. Swapping an access token for a key changes nothing here, since neither can read it.

## 503 on a Messages API request

If the error is `storage_not_ready` and the workspace has just been given a bucket, wait a minute and send the request again. Hold back real traffic until the setup has been verified.